The scopes reference in the Zoom plugin for Claude (anthropics/knowledge-work-plugins) sets out three best practices for Zoom OAuth scopes, the permissions an app requests during authorization:

1. **Request minimum scopes**: ask only for what the app needs.
2. **Explain to users**: say why each scope is needed.
3. **Handle denied scopes**: provide a graceful fallback.